Adding, changing or deleting a telemetry destination used to be possible with a Console API key, and as of the December 16, 2026 entry in Anthropic's Claude changelog it is not. The key keeps two abilities: it can view the destinations and it can test them. Anyone who needs to edit a destination has to switch to the Console itself, sign in to the ant CLI as an admin, or use an admin token belonging to a service account. The changelog headline for this restriction reads "Console API keys can now only view and test telemetry destinations".